Language such as below, at or above grade level belongs only in documents written for the teacher. Students who get tiered materials see a group letter instead: A stands for below grade level, B for at grade level and C for above it. The labeling applies if the teacher requested leveled or tiered student materials. It is the Group A / B / C convention set by the output contract of Anthropic's `k12-lesson-plan-creation` skill, found in the anthropics/k12-teacher-skills repository.